After a server restart, a greenhouse monitoring service finds its Claude agent's session still active but going nowhere. The agent asked for a sensor reading during the outage, and nothing has answered it.

In Claude Managed Agents (beta, C# SDK), a reconnecting client catches up in two steps once it has opened a new stream and found no reason to stop.

First, it goes through the whole history from `(await client.Beta.Sessions.Events.List(session.ID)).Paginate()` and answers the tool calls that are still waiting. Reading all of it matters, since the server's result for a call can arrive before the call itself. During this step the client ignores events with no `ProcessedAt`, and it doesn't count them as handled.

Second, it reads the new stream with `stream.Enumerate()`, skipping event IDs that it has already handled.

One caution applies to the first step: a call whose result failed to send also looks waiting, and it must never be started twice.